**`ant auth status` for Amazon Bedrock**

`ant auth status` is the `ant` CLI command for checking whether requests to Claude will go to Amazon Bedrock. Run it with the same Bedrock region setting that you use for the request, whether that is `ANTHROPIC_BEDROCK_REGION` or `--bedrock-region`. In the output, confirm that the `Bedrock` row is marked `(active)`. The check is useful because settings such as `ANTHROPIC_API_KEY` or an `ant` profile take precedence over the region.

```bash
ANTHROPIC_BEDROCK_REGION=us-west-2 ant auth status
```